An electrician wants his finished monthly figures stored where he can find them, but he does not want anything emailed to his accountant before he has read the wording. The close-month skill in Anthropic's small-business plugin separates those two actions in Step 3, where the report-builder skill delivers the close packet, the merged report of the closed month and its forecast. Saving the packet to the owner's own drive is automatic. Sending it to an accountant or anyone else is not: Claude is told to draft the message, show it, and wait. The rule appears again among the skill's prohibitions: "Do not send the packet to an accountant without approval." The electrician therefore gets his files saved and a draft to review before anything goes out.